While chatting with Claude, Leila, a quality analyst at a dialysis provider, had it build a summary she liked. Now she wants to put it on a page that colleagues can open, or recreate it in a desktop agent session. Her Claude Enterprise organization has activated HIPAA compliance and accepted Anthropic's Business Associate Agreement (BAA).

What she made is an artifact, and BAA eligibility for Artifacts in Claude Enterprise is limited to chat. Three other forms are not covered: published artifact pages, artifacts in Cowork (local mode), and artifacts in Claude Code (local mode). They stay uncovered even if they are accessible in her organization. Both of Leila's plans would therefore take the work outside the agreement. To remain within it, she should keep working on the artifact in chat and avoid publishing it.